Some Bundle edits have to be handed to a person working in claude.ai, because the Claude Tag API, a beta for Claude Enterprise organizations only, refuses them. Limited changes to certain Bundles can go to a channel manager or an on-call member. Creating, editing, or deleting Bundles in general goes to a Claude Tag admin or an organization owner. If the task is deleting a Bundle applied to channels by name through a channel rule, only an organization owner can do it.